Accountants at Mei's firm see a cryptic string, `rt-fin-02`, in their model menu. Mei has taped a note beside the shared printer explaining which string to choose.

The firm uses Claude Desktop on third-party (3P), and `rt-fin-02` is a routing alias on its gateway. The `labelOverride` field of an `inferenceModels` entry sets the display name for an ID that the picker can't turn into a readable name, such as a gateway routing alias or an Amazon Bedrock application inference profile ARN. `inferenceModels` is the key that lists the picker's models. Mei writes the entry as an object:

```json
{
  "inferenceModels": [
    { "name": "rt-fin-02", "labelOverride": "Finance assistant" }
  ]
}
```

Users now see "Finance assistant". Claude Desktop still sends `name` to the provider, so the gateway keeps receiving `rt-fin-02`.